A backend developer has just merged a pull request that changes how a setting in her product behaves. The team's GitBook site still describes the old behavior, and she would rather not write the update from scratch.

In the Claude Marketplace, the GitBook plugin offers document-code-change, a skill whose listing says it will "automatically document a change in your product's code." The developer supplies a starting point for it to work from. The listing names five kinds: a ticket, a pull request, a thread, pasted context, or an existing docs draft.

Her merged pull request is one of those accepted inputs, so she can point the skill at it directly. A teammate whose change was only discussed in a thread, or who has a half-finished draft, could point document-code-change at that material instead.